Two engineers at a fitness studio chain split the work on live classes. Mei builds the iPhone app, and Tomasz runs the server that issues the tokens the app uses. Mei wants to move the app to a newer video library this sprint and asks whether she can do so without involving Tomasz at all.

The Zoom plugin for Claude addresses this in the iOS versioning reference of its video-sdk skill. Its first compatibility note for the Zoom Video SDK reads: "Keep iOS SDK and backend token claims aligned to same release train."

Token claims are the fields that the backend puts inside a token, and a release train is a line of releases that belong together. Following that advice, Mei treats her SDK change as a shared task: she tells Tomasz which release she is moving to, and he checks that the backend's token claims match that same release train.